**`webhook-id`: case-insensitive lookup, idempotent use**

`webhook-id` carries a value unique to one Inference hooks delivery, identical to `request_id` in the request body, and an AI security server uses it as the idempotency key. Like `webhook-timestamp` and `webhook-signature`, its name leaves Anthropic in lowercase, but a proxy may re-case it on the way. The server, an HTTPS service that gives verdicts for a Claude Enterprise organization, therefore looks header names up without regard to case. One Python approach normalizes the `headers` dictionary first:

```python
lowercased = {name.lower(): value for name, value in headers.items()}
message_id = lowercased["webhook-id"]
```